**Q: If I enable both search and fetch for Claude, won't it just retrieve the full text of every hit? That seems wasteful.**

Avoiding that is the point of the pattern. Combining Anthropic's web search tool (`web_search_20260209`) with its web fetch tool (`web_fetch_20260209`) is called cite-then-fetch, and it gives each tool a separate stage. Search surfaces candidate URLs along with snippets. Claude inspects those snippets, picks the two or three results that actually look relevant, and fetches the full page content for only those. Nothing has to be fetched upfront, and the results that look off-topic stay as snippets.